An administrator who wants a former member's account and data gone for good from a Claude Team or Enterprise organization can't get there by removing the member, because removal leaves both the account and its data in place. The route is a deletion request to Anthropic Support, which an Owner or the Primary Owner can make for a removed user. There is no way to reverse the deletion afterward.